**Seeing members' Claude Academy progress through the Claude API**

An organization that wants to see where its members stand in Claude Academy courses can request that information from the Claude API. The request is a GET to the following path:

```
GET /v1/organizations/academy/enrollments
```

What comes back is a list of the members' Academy Enrollments, each covering one person's progress in a single course. Anthropic's API reference names this operation List Academy Enrollments and documents it on the Academy page of the organization endpoints.